**`meeting.participant_joined`, `meeting.participant_left` and `recording.completed`**

`meeting.participant_joined`, `meeting.participant_left` and `recording.completed` are Zoom webhook events described in the meeting-lifecycle example of the partner-built Zoom plugin, part of anthropics/knowledge-work-plugins. According to that example, `meeting.participant_joined` fires when a participant joins and `meeting.participant_left` fires when a participant leaves. `recording.completed` fires at the point when a cloud recording finishes processing.